Realized Gains & Losses is a TRES Finance transaction report with the API type `EXTENDED_RAW_TRANSACTIONS`. According to the TRES Finance report catalog in the tres-report-advisor skill, it is the go-to report for tax and capital gains. The export contains four Excel tabs: Summary Per Asset, Summary Per Year, Summary per Tx Activity and raw_data. Annual totals can be read at a glance on the Summary Per Year tab.